Suppose a lawyer who doesn't run a student clinic installs Anthropic's legal-clinic plugin, from the claude-for-legal GitHub repository, and starts its setup, unsure whether the tool fits his work.

He finds out before any interview question. The plugin's `cold-start-interview` skill, which handles one-time setup, tells Claude to show a brief preamble first, three or four short lines and nothing more. Its opening line names the audience: "`legal-clinic` is for supervising attorneys setting up a law school clinic and onboarding students."

Right after that, the preamble asks "Not your area?" and gives a command for people who have landed in the wrong place:

```
/legal-builder-hub:related-skills-surfacer
```

That is where the lawyer is pointed. A supervising attorney who does run a clinic reads on to the rest of the preamble, which asks whether to do a quick or a full setup.